Hana, a business analyst, needs to find records in her company's product management platform and understand how they relate to one another. She checks which tools Claude would have for fetching, searching and acting on them.

Her company uses Productboard, and the Productboard connector in the Claude marketplace has a group of tools prefixed `entities_`. Those for retrieving, searching and operating on entities include:

- `entities_get_entities`
- `entities_search_entities`
- `entities_hybrid_search`
- `entities_get_entity_relationships`
- `entities_describe_entity_hierarchy`
- `entities_get_entities_guide`
- `entities_entity_operations`

Two of the names refer to search, and two refer to structure, namely relationships and hierarchy, which match her interest in how records connect. The other three refer to getting entities, an entities guide and entity operations. These seven are among the connector's 11 `entities_` tools, and Claude sees only what Hana can see in Productboard.